Changes to a custom role's Mobile app restriction on Claude Enterprise plans are logged as `org_role_permission_added` or `org_role_permission_removed` in audit logs, and as `rbac_role_permission_added` or `rbac_role_permission_removed` in the Compliance API. In both places, the `action` field shows the restriction. Block unmanaged apps appears as `taint_public_mobile_apps_blocked`. Block all mobile apps appears as both that value and `taint_managed_mobile_apps_blocked`.